Set Workspace Rate Limits (`POST /v1/organizations/workspaces/{workspace_id}/rate_limits/{rate_limit_id}`) is the Claude API endpoint that sets or clears rate-limit overrides for one rate-limit group in a workspace. Its changes take effect within about an hour. The response already shows the targeted group's entry with the request applied, but the change itself can need up to roughly that hour to take effect.